With the bucket selected and the cursor over the save control, a developer at a used-book marketplace notices that she is signed in to the company's prototype Anthropic organization. The Amazon S3 bucket was built for the main one.

She should stop there. In Enterprise Frontier Safeguards (beta), customer-owned storage keeps a workspace's Sealed Safety Data in your own bucket, and the first use of that bucket ties it to the organization using it. First use means:

- in the Claude Console, selecting the bucket for a workspace and saving, or creating a workspace with it
- in the Admin API, the first attach request that succeeds

Four things get tied: the bucket, its name, its key, and its roles. Treat the tie as permanent, and make no plans for another Anthropic organization to use any of them for customer-owned storage.